To have Claude work on a GitHub pull request when someone asks, a teammate with write access adds the `claude-pr-steward-watching` label or posts this comment:

```
@claude steward
```

Drafts can be started this way, but the comment and the label have no power over the other pull requests that PR Steward skips. This is how PR Steward, which pushes commits for review feedback and attempts to fix failing checks, behaves in a repository whose **Steward** menu is set to **Manual (@claude steward)**. A developer's **Act on its own** choice can also start it there.